By accident, a developer pointed a bakery chain's allergen-label drafter at an identity token file that does not exist. The service was supposedly moved to keyless sign-in last month, yet its Claude API calls keep succeeding.

The likely explanation is a leftover `ANTHROPIC_API_KEY`. Workload Identity Federation exchanges a JWT from the workload's identity provider for a short-lived Anthropic token, but the API key variable ranks above the federation tiers in the Anthropic SDK's credential precedence. The first source that yields a credential wins, so a forgotten key silently overrides federation. To find out, the developer runs the CLI command that reports which source won:

```bash
ant auth status
```

If the API key won, `ANTHROPIC_API_KEY` must be unset everywhere the workload runs. That covers the container environment, CI secrets and shell profiles.